Anthropic's collaborative approach to implementation and ongoing support was what distinguished Claude from competitors for TRY, according to Anthropic's case study on the Norwegian communications group's use of Claude Enterprise. The approach offered strategic partnership potential. That potential matched two traits of TRY: its entrepreneurial culture and its focus on quality over quantity.